**System requirements of the Spring AI Brave Search chatbot**

The Spring AI Brave Search chatbot, the Java example client for the Model Context Protocol (MCP), has five prerequisites:

- Java 17 or higher
- Maven 3.6+
- npm
- an Anthropic API key for Claude
- a Brave Search API key

Installing npm also provides `npx`, the command that the example's server configuration uses to launch the Brave Search MCP server. All five should be in place before setup begins.